**Briefing: three details of the cwc-makers `/maker-setup` command file**

This briefing is for anyone reading `commands/maker-setup.md` in the cwc-makers plugin, part of the anthropics/claude-plugins-official repository. The file defines `/maker-setup`, the slash command that onboards a Code-with-Claude Makers Cardputer using code from the GitHub repository moremas/build-with-claude.

**The frontmatter setting.** Apart from its description, the header block at the top of the file contains one line:

```
disable-model-invocation: true
```

The plugin's README lists the command as user-invocable under the name `/maker-setup` and calls it the intended entry point. It says separately that the plugin's two skills, `m5-onboard` and `cardputer-buddy`, are also auto-triggered by Claude when relevant.

**The download line for macOS and Linux.** When `git` is not available on either of these systems, the command has Claude fetch the repository with this line:

```
curl -L https://github.com/moremas/build-with-claude/archive/refs/heads/main.tar.gz | tar xz && mv build-with-claude-main build-with-claude
```

The line pipes the `main.tar.gz` archive from `curl` straight into `tar xz`, then uses `mv` to rename the extracted `build-with-claude-main` folder to `build-with-claude`. It applies only to the case without `git`, and Windows has a separate PowerShell line.

**The approach to updates.** The command takes the position that an update mechanism is unnecessary. Its wording is that "Re-running `/maker-setup` later just re-downloads (~500KB) — no update mechanism needed." Running the command a second time therefore fetches the build-with-claude repository again, a download of roughly 500KB.